# Troubleshooting bash calls in the orchestration mode example

These entries cover Anthropic's Python orchestration mode example for the Claude API, an agent that fans work out to subagents and runs the `bash_20250124` tool locally.

**A `cd` or `export` from one call is gone in the next.** For clarity, the example starts a fresh subshell for every call. The `bash_20250124` contract describes a persistent session, which the example does not maintain. In a production agent, put a long-lived shell behind the tool so that working directory, environment and the `restart` action behave as documented.

**Commands cannot find the project's files.** Bash runs in the directory from which the example was launched, so start it inside the project. Also check `DOC_TEST_MODE`, an environment variable meant for an automated docs harness. When it is set, bash gets a throwaway fixture directory that is deleted on exit. Leave it unset for your own runs.

**The result is "bash error: no command was provided."** The `handle_bash_block` function, which dispatches each bash tool call, returns this error when `command` is missing, empty or not a string.

**The result is "Shell restarted." and the command never ran.** The same function looks at `restart` before anything else. If that input is true, it returns the message at once, even when a `command` is also present.

**The output looks unusual.** The `run_bash` function executes the command and returns `(output, is_error)`, adding its own markers:

| Text | Cause | `is_error` |
|---|---|---|
| `command timed out after 60s` | The command exceeded the timeout | `True` |
| `(exit code N)` prefix | The exit status was nonzero | `True` |
| `(no output)` | Stdout and stderr were empty | Depends on the exit status |

A failing command that prints nothing shows both the exit code prefix and `(no output)`.